Hannah answers the same handful of questions every week at her upholstery workshop: what it costs, how long it takes, whether she collects furniture. She is thinking of putting them on her site and is tempted to make up a tidier list.

The seo-ai-visibility skill in Anthropic's small-business plugin supports the page but not the invention. Its content rewrite guide says customers ask questions out loud now, so a page organized around real questions performs on both sides, for people and for machines. The questions should be ones the owner actually gets, pulled from email, the inbox, quote requests and reviews. The guide's reason is short: "Invented FAQs read like invented FAQs" (a FAQ being a list of frequently asked questions). Hannah's best material is already in her messages and reviews, so the list starts there.